Earlier technology changes in the legal industry introduced only incremental ways of working, according to Anthropic's Problem Solvers page, and one founder is betting that AI is different because each new model release significantly "raises the tide." His company is thinking about how to build "the boats on top of that rising tide," so that its system improves with every model released. That founder is Max Junestrand, co-founder and CEO of Legora.